A food-truck route planner scales its machines down after the lunch rush, and the scheduler sends each process a termination signal. Some machines run their Claude agent's tools from the command line, others from a TypeScript program. The team wants both kinds to stop in an orderly way.

Both are workers for a self-hosted Claude Managed Agents environment. The `ant` CLI's `ant beta:worker poll` needs no extra code: on SIGTERM or SIGINT it drains in-flight work and then exits cleanly.

The TypeScript SDK's `EnvironmentWorker` accepts a `signal` option, and you connect it to the process signals with an `AbortController`:

```typescript
const ctrl = new AbortController();
process.once("SIGTERM", () => ctrl.abort());
process.once("SIGINT", () => ctrl.abort());

await new EnvironmentWorker({
  client,
  environmentId,
  environmentKey,
  workdir: "/workspace",
  signal: ctrl.signal
}).run();
```

Here `client` is the `Anthropic` client, and the ID and key identify the environment.